For payments and commerce, business-pulse (a skill in Anthropic's small-business plugin) pulls 7-day settlements, sales trend and failed or pending transactions from PayPal or Square. If Stripe is connected, it adds settlements, sales trend, failed payments and any new disputes, and a fresh dispute goes straight to the watch list. When connected, Shopify contributes orders, revenue, sales trend and fulfillment issues, and Square contributes fulfillment issues as well.